**The Windows message loop thing only matters for Zoom SDK authentication, correct? Once I'm logged in I figured I could drop it.**

That's mistaken. The Zoom plugin's Windows message loop guide, in Anthropic's knowledge-work-plugins repository, says a Zoom Windows SDK app must be processing Windows messages any time it waits for an SDK callback. It names `onAuthenticationReturn()`, but also `onMeetingStatusChanged()` and `onRawDataFrameReceived()`, and it extends the rule to any other SDK callback. The SDK dispatches callbacks through the Windows message pump, so if your app stops calling `GetMessage()` or `PeekMessage()` after authentication, later callbacks are queued and never delivered.